**Phrasing the request that a plugin eval sends**

A good test request for a Claude Code plugin sounds like something a real user would type. It describes a task that one of the plugin's skills is meant for and leaves the skill's name out. A commit-message skill, for instance, would be tested by describing a code change and asking for a commit message. With `claude plugin eval`, that text is sent to Claude on every run of the case, and it lives below the frontmatter in the case's `prompt.md`.